An access token printed by `gcloud auth application-default print-access-token` authorizes the request when a Claude Message Batch is canceled through `claude.googleapis.com`. The project and workspace ID are segments of the path, written as `projects/$ANTHROPIC_GOOGLE_CLOUD_PROJECT` and `workspaces/$ANTHROPIC_GOOGLE_CLOUD_WORKSPACE_ID`, with `locations/global` between them. Put together, they form the Cancel a Message Batch call for Google Cloud (Anthropic managed):

```bash
curl https://claude.googleapis.com/v1/projects/$ANTHROPIC_GOOGLE_CLOUD_PROJECT/locations/global/workspaces/$ANTHROPIC_GOOGLE_CLOUD_WORKSPACE_ID/invoke/v1/messages/batches/$MESSAGE_BATCH_ID/cancel \
    -X POST \
    -H 'Content-Length: 0' \
    -H 'anthropic-version: 2026-10-21' \
    -H "Authorization: Bearer $(gcloud auth application-default print-access-token)"
```